Background notes finished, a trademark lawyer at a beverage company is ready to write to a competitor, and he wants privilege and waiver questions checked along the way. The second step of the demand-letter workflow in the `litigation-legal` plugin, part of Anthropic's claude-for-legal repository, is:

```
/litigation-legal:demand-draft [slug]
```

Here `[slug]` is the name of the letter's folder, for example `ceasedesist-competitor-x-2026-04`. The command does four things. It runs an FRE 408 / privilege / waiver checklist, drafts the letter as a `.docx`, writes `checklist.md` (the post-send checklist), and offers to create a matter, a dispute tracked in the portfolio. It follows the first step, `/litigation-legal:demand-intake [title]`, which writes `intake.md`. The resulting letter is a draft that the lawyer reviews and verifies.